**What "invoiced billing" means for an app owner**

The term invoiced billing, as used in Claude Platform's Linked billing feature, describes how the organization that owns the app pays for its own API usage. Anthropic sends that organization an invoice, and the organization doesn't buy prepaid credits. Linked billing is an OAuth app feature in beta, in which customers link their organizations to a developer's app. The term matters there because an app from an invoiced organization skips Anthropic's review when it's published.